Voice mode and dictation in Claude run on different sets of platforms. According to Anthropic's Claude changelog entry of December 17, 2026, voice mode, which is for talking with Claude, works on Claude for iOS and Android, on Claude Desktop, and on the web. Dictation, which is for speaking prompts, works in Claude for iOS and Android.